**Worked example: showing an owner what the website says**

The smb-onboard skill in Anthropic's Small Business plugin reads a business owner's website during onboarding and then reports back. Its website-research reference supplies this sample message for an HVAC business:

```
Read your site. Looks like: commercial HVAC repair and maintenance, Denver
metro, same-day service is a big deal to you — it's on every page. Found a
deep green and a slab serif in your branding.

Anything off, or should I use that for your reports too?
```

**It arrives before storage.** Claude is told always to show its findings before it stores anything.

**It is brief.** The stated reason is that "a wall of extracted facts is worse than the interview it was meant to replace."

**It points to evidence.** The remark about same-day service is tied to what appears on the pages. Claude is told not to infer anything the site doesn't actually say and to flag whatever is inferred rather than read. A starting price printed on a pricing page counts as a fact, while "looks premium" from a photo counts as a guess.

**It includes the branding.** The deep green and the slab serif appear in the same message as the business summary. They go into the welcome artifact's tokens, per `shared/artifact-style.md`, only if the owner confirms, and the colors then carry into every later artifact.

**It invites a correction.** If the owner replies that a detail is wrong, Claude is told to treat that as expected and not as a failure. Sites go stale, and an owner catching one wrong detail in ten seconds is the whole point of showing a draft instead of silently storing it.